# Glossary: five terms used with Managed Agents memory stores

Memory stores let an agent in Claude Managed Agents carry information from one session to the next. They are in beta on every model. The terms below cover memory history and store upkeep.

**Memory version.** An immutable record (`memver_...`) created by every mutation to a memory. Fetching a single version returns the same fields that the version list shows, plus the full `content` body (`Content` in C# and Go). In Python, pick an ID from the list and call `client.beta.memory_stores.memory_versions.retrieve(version_id, memory_store_id=store.id)`. Past versions might be deleted after 30 days.

**Head.** The current version of a live memory. The head is the version that redaction refuses.

**Redact.** An operation that scrubs the content out of a historical version and keeps the audit trail of who did what and when. It exists for compliance workflows such as removing leaked secrets, removing PII, or fulfilling user deletion requests. To scrub text that is still in the head, such as a leaked secret, write a new version of the memory or delete the memory first, and then redact the old version:

```python
client.beta.memory_stores.memory_versions.redact(
    version_id,
    memory_store_id=store.id,
)
```

**Dreaming session.** A run that consolidates fragmented content into a separate new output store. The original store isn't modified, so it ends up no smaller. The developer switches sessions to the output store and afterwards archives or deletes the original.

**`read_only` access.** The mode in which a session can consult an attached store without writing to it, in contrast to `read_write`. It suits sessions that merely look up shared reference material. It also suits a store that has outgrown its useful scope and is attached next to a fresh one, so that the agent reads both and writes only to the new store.